Two colleagues at a logistics company compare notes. Amara says Claude Code reads web pages in VS Code without ever asking her, while Ben says it stops for approval before a fetch. Both are right, because they use different permission modes.

Terminal and VS Code sessions of Claude Code start in auto mode by default. In auto mode, WebFetch, the tool Claude uses to look something up on a web page, shows no prompt before a fetch. A classifier reviews the fetch instead and can block it. The exception is a domain matched by an `ask` rule, which still brings a prompt.

Ben had switched to `acceptEdits` mode. There, and in Manual mode, Claude Code asks for permission before a fetch, apart from allowed domains and a built-in set of preapproved documentation domains. Amara gets a prompt for a particular site by adding a `WebFetch(domain:...)` rule to `ask`.